Before a budget meeting, the lead developer of a veterinary clinic's appointment-reminder service wants to put dollar figures on three ideas for cutting Claude API spend. He remembers roughly what each model cost when he built the service and plans to type those numbers in.

Remembered rates and figures are not a reliable source for any Claude model. Two current Anthropic pages supply them instead. The Pricing page gives per-model rates and multipliers, such as those for cache writes and cache reads. The Cost Optimization page gives measured savings expectations and the recommendation for which model to start with.

He should fetch both pages before writing down any amount, note when he fetched them, and cite the page beside each figure. If no current source is available and a number is still wanted, it gets the label "unverified - from memory" everywhere it appears.